The numbers are in at a rooftop solar installer, and nobody can say whether they are good. A Python SDK script sent past tickets to `claude-haiku-5-5` through the Claude API and returned, for each one, whether the predicted intent matched the actual intent, plus the call's token usage. The developer likes the results, while the operations manager is unconvinced.

Those values are what is needed to measure accuracy and cost per classification, but they do not complete the evaluation. A proper evaluation of Claude ticket routing also requires clear thresholds and benchmarks that define a good result. The installer should write down a target for each metric and compare the script's output against it. Example thresholds are 95 percent accuracy out of 100 tests and a 50 percent average cost reduction, across 100 tests, from the current routing method.